Checking whether a newly registered OpenTelemetry destination on the Claude API is active means looking one level deeper than a string comparison. Every destination starts enabled, and the create response expresses that as a nested object rather than the bare value `"enabled"`. Code that parses the result of Create a Telemetry Destination should therefore read `state.type`. The field holding this status is `state`, and on creation it looks like this:

```json
"state": {"type": "enabled"}
```